**What value should `max_tokens` have for agent turns? Responses get cut off, but a big number scares me.**

If your Claude API attempts end with `stop_reason: max_tokens`, meaning the output hit the cap, raise the cap to 64,000:

```json
"max_tokens": 64000
```

That value covered nearly everything in Anthropic's tests: only 7 of about 18,000 turns ran longer. As for the bill, cost per solved task did not rise in those tests. The results are internal and directional, not guarantees, so confirm them on your own workload by tracking cost per solved task before and after the change. For protection against overspending, set a workspace spend limit as the backstop.